The Skills Portfolio Log is an Excel workbook that Claude can build as an evidence bank of a person's past work. It can have five tabs: a project log with metrics, a skills inventory with proficiency levels and proof points, quantified achievements, STAR stories (behavioral interview stories) mapped to competencies, and a learning log. In Claude Academy's example, the workbook held 5 completed projects, 19 skills, 12 resume-ready bullets, 7 STAR stories and 12 courses, books and workshops.